An empty `processed_at` on an event in a Claude Managed Agents session's history means the event is still queued. When a client merges that history with the live SSE stream and dedupes by ID, it should pass over such events and keep their IDs out of its seen set. The stream sends each one once it has been processed. In Python SDK code:

```python
seen = set()
for ev in history:
    if not ev.processed_at:
        continue
    seen.add(ev.id)
    yield ev
```